**Turning an external JWT into an Anthropic access token**

A workload that already has an OIDC identity from an outside issuer can exchange its JWT for an OAuth access token on the Claude API. Once the JWT is verified, its contents are checked against a set of match conditions, and a token is minted for a target identity. That token covers a single enabled workspace, and where more than one is enabled, the choice is made by the caller during the exchange. The object that defines this behavior is the federation rule, returned by the beta API as `BetaFederationRule` with `type` equal to `"federation_rule"`.